**When an agent discovers no Agent Skills**

A session can start in which the agent scans for Agent Skills and finds none. To avoid confusing the model, the right response is to say nothing about skills at all. The instructions on how and when to load skills are dropped, along with the catalog that would normally list each skill's name and description. Two leftovers in particular should be avoided: a skill activation tool registered without any valid options, and a catalog reduced to an empty `<available_skills/>` block.